**Q: The probe has `suggest_patches` set to `true`, so the Claude Security Action will always try to suggest fixes, right?**

Not always. That value in the probe file, `.git/claude-security-probe.json`, is necessary, but the Claude Security plugin's ci-review skill checks a second condition: no finding's `cwe_id` or `other_cwe_ids` may hold CWE-798, CWE-259, CWE-321 or CWE-671. If either condition fails, the skill skips the patch step.

One finding with any of those four CWE ids affects the whole review, which then shows no finding's text and no fix. The step that explains the findings of the change is skipped as well.